Every formatting element that a developer requires from Claude, from key names to nested tags, belongs in the prompt in precise form. A feedback analysis might list its JSON keys, a sales report might show its XML tags, and a layout that suits neither notation can be given as a custom template. Anthropic calls this consistency technique specifying the output format, and its aim is for Claude to follow each required element.